A city council aide named Tomás has to brief his boss on electric bus programs. His usual method is to open fifteen browser tabs and paste excerpts into one document. Web search in the Claude apps can do this gathering for him. It lets Claude look things up on the live web, and a user can request multiple sources: Claude can gather and synthesize information from various sources to give a comprehensive view. With a supported model such as Opus 4.8 and web search enabled, Tomás writes, "Search the web and combine what several different sources report about electric bus rollouts." The response includes citations and source links that he can check. If his office uses a Team or Enterprise plan, an Owner or Primary Owner must first enable web search in Organization settings > Capabilities.